**How to capture a plan from a plan-mode agent (Claude Agent SDK, Python)**

With `permission_mode="plan"`, an agent writes a detailed plan but executes no actions. The Claude Cookbook chief of staff notebook, configured for `claude-opus-5-5`, saves that plan for review in three steps.

*Step 1: configure the client.*

```python
from claude_agent_sdk import ClaudeAgentOptions, ClaudeSDKClient

options = ClaudeAgentOptions(
    model="claude-opus-5-5",
    permission_mode="plan",
    cwd="chief_of_staff_agent",
    setting_sources=["project"],
)
```

Set `setting_sources` explicitly. The option decides which filesystem settings the SDK loads, such as slash commands, CLAUDE.md, subagents and hooks, and `["project"]` limits loading to the project's `.claude/` directory.

*Step 2: tell the agent where the plan goes.* The prompt gives three instructions, each with a purpose. Forbidding the Write tool avoids detours through the file system. Asking for the plan directly in the response makes the text flow through the message stream, which is the series of messages your code receives from `agent.receive_response()`. Requiring `<plan> </plan>` XML tags lets your code cut the plan cleanly out of a response that may be verbose.

*Step 3: extract and validate.*

```python
import re

def extract_plan_from_text(text):
    """Extract content between <plan> tags, return None if not found or empty."""
    match = re.search(r'<plan>(.*?)</plan>', text, re.DOTALL)
    if match:
        extracted = match.group(1).strip()
        if len(extracted) > 200:
            return extracted
    return None
```

The function returns tagged text only when it is longer than 200 characters, and `None` in every other case. The regular expression also matches tags that hold nothing or almost nothing, so without the length test an extraction could appear to succeed and leave an empty plan file behind.